**"Confirm that the CA is active": step one of the certificate check**

"Confirm that the CA is active" is the first step in checking your own server certificate for a Claude Enterprise MCP tunnel. You print the SHA-256 fingerprint of `ca.crt`, and an Owner finds it under **Certificates** on the tunnel's page to see whether that certificate authority (CA) is active. The step comes first because the OpenSSL commands that follow compare only local files. Skip it only if you added the CA earlier in the same task.